**A flood-risk report that stalls mid-analysis**

A flood-risk reporting service uses server tools, which the Claude API runs itself. One response comes back as `pause_turn` with a tool call that has no result, and the developer considers running the call locally.

There is no need. When the request enables Resumable Messages (beta, header `resumption-2026-10-08`), a `pause_turn` response carries `stop_details.resumption` and holds no incomplete block. Resuming with its token makes the API execute each server tool call that still lacks a result, apart from skipped calls:

```json
"resumption": { "type": "enabled", "token": "Er0BCkYIBxgC..." }
```

One more value may have to travel along. If any response of the turn returned a `container` object, each resuming request must send the latest container ID. A response can also come with no token, which needs separate handling.